Answering interview questions is avoidable for a developer who already has a web page to onboard from. The Claude Managed Agents onboarding command can take that page in place of the interview it would otherwise run to set up a hosted agent. The developer selects this path by writing the page's URL directly after the subcommand:

```
/claude-api managed-agents-onboard https://...
```